Claude for Manufacturing is a plugin kept in Anthropic's `anthropics/claude-plugins-official` repository on GitHub. It contains twelve skills for the work a plant runs on, including quoting make-to-order jobs, writing nonconformances and 8Ds, diagnosing breakdowns and reporting the morning numbers. Its maintenance status is reference implementation: it is not actively maintained or monitored, and it is not accepting contributions. Issues and pull requests may not receive a response, and the project is provided AS IS, without warranty.